The runner for a subtitle-translation eval is finished, and its author is eager to launch all three hundred clips against her Claude app overnight and average the scores in the morning. A quick try printed "0.9", which looked healthy enough.

In the claude-api skill's eval workflow, a freshly built runner is first run once as a pilot. That pilot covers the full input set when it is cheap, or just a handful of inputs when it is not. Three hundred clips is the expensive case, so a few clips will do. Before computing any metric, she opens `results.jsonl` and reads the row the runner actually wrote, because a printed score says nothing about whether the other fields were recorded. She checks that `model`, `usage`, the trace file and her chosen guardrail fields are present and non-trivial, and fixes the runner until one row is complete.